# Lint rules for a shared request builder that targets Claude Fable 5.2

A team with one request builder for many services can catch invalid Claude Fable 5.2 requests before they reach the Messages API. This Python function covers the first two rules.

```python
def lint_fable_5_2(request):
    problems = []
    thinking = request.get("thinking", {}).get("type")
    if thinking in ("enabled", "disabled"):
        problems.append("omit thinking or use adaptive")
    choice = request.get("tool_choice", {}).get("type")
    if choice in ("any", "tool"):
        problems.append("forced tool use is not supported")
    return problems
```

**Rule 1: thinking.** Claude Fable 5.2 always uses adaptive thinking. Both `{"type": "disabled"}` and `{"type": "enabled"}` with `budget_tokens` return a 400 error. Thinking depth is set through effort.

**Rule 2: tool choice.** `{"type": "any"}` and `{"type": "tool", "name": "..."}` return a 400 `invalid_request_error`. Callers who need schema-valid JSON should keep `{"type": "auto"}` and set `strict: true` (strict tool use), or use JSON outputs.

**Rule 3: encryption keys.** If the organization uses customer-managed encryption keys, flag `strict` and JSON outputs too. Structured outputs, which include both, aren't available there for Claude Fable 5.2 or Claude Mythos 5.2, and the caller's code has to validate tool input.

**Rule 4: computer use.** Flag `computer_20251124` and point to `computer_toolset_20260801`, because Claude Fable 5.2 and Claude Mythos 5.2 answer the older tool with a 400 `invalid_request_error`. Exempt Amazon Bedrock, where both models accept it when the InvokeModel body lists `computer-use-2025-11-24` in `anthropic_beta`.

**Rule 5: advisor pairing.** The advisor tool (beta) needs an advisor at least as capable as its executor, the model using the tool. With a Claude Fable 5.2 or Claude Mythos 5.2 executor, flag any advisor `model` other than `claude-fable-5-2` or `claude-mythos-5-2`, since the API returns a 400 `invalid_request_error`. Have callers update executor and advisor together, in new conversations.